Triage, search, and free/busy lookups in Claude for Outlook reach past the email that is open, so they stay unavailable until a one-time approval to read the mailbox is in place. When the Microsoft 365 administrator has to give that approval, the setup screen shows "Your admin needs to approve access". Use "Copy link for your admin" to get a link to send them, and once they have approved it, confirm with "I've been approved".